Being a Claude Enterprise organization without HIPAA readiness enabled is the condition for calling `GET /v1/organizations/connector_request_blocks/{directory_connector_id}` in the Claude API. An organization on Claude Platform (Claude Console) has no access, and neither does one where HIPAA readiness is enabled. These limits are those of the Connectors API, which is in beta and contains this endpoint, Get Connector Request Block, for reading the organization's block on a single directory connector.